An alert for a gardening-advice chatbot fires because yesterday's Claude spending supposedly passed $48,000. The real figure was under $500. The alert script had read a field and treated it as dollars.

On `GET /v1/organizations/analytics/cost`, part of Claude Platform's beta Usage and Cost Analytics API, money values are decimal strings in cents. An `amount` of `"48250"` means $482.50. There are two such fields:

- `amount` is the cost after discounts and before credits.
- `list_amount` is the list price.

In Python, given one `row` from the JSON response's `data`:

```python
from decimal import Decimal

cost_usd = Decimal(row["amount"]) / 100
list_usd = Decimal(row["list_amount"]) / 100
```

The alert should compare `cost_usd` with its dollar threshold. Because `amount` comes before credits, it doesn't show what remains once credits are applied. For billed amounts, use the invoice.